**Why an answer built on search results has no citations**

When a Claude Messages API response from a model such as `claude-opus-5-6` uses supplied search results but cites nothing, the first thing to check is the default: citations for search results start out disabled. A `search_result` block, which holds a source, a title and text, must opt in explicitly. Adding the setting below to the block makes Claude put citation references on those text blocks of its answer that rely on the result, with no special prompting.

```json
"citations": { "enabled": true }
```